In the report built by `tres-asset-balance-validation`, a skill of the TRES Finance plugin for Claude Code that validates wallet balances against DeBank, some rows carry two badges instead of one. These are DeFi position rows for which TRES has a matching position. Each shows a purple `POSITION` badge and, alongside it, a match-status badge reading `MATCH`, `MINOR` or `MAJOR`.